**Settings that go inactive after a Claude for Government gateway sign-in**

After a user of the Claude Code command-line tool completes the Claude for Government sign-in, the organization's settings switch off a fixed group of six settings, regardless of where they were configured. Administrators preparing devices for this early access setup should not count on any of them working after sign-in:

- `awsAuthRefresh`
- `awsCredentialExport`
- `gcpAuthRefresh`
- `otelHeadersHelper`
- `apiKeyHelper`
- `proxyAuthHelper`

The last one matters for networks whose proxy depends on it, a case to bring to the agency's Anthropic representative ahead of deployment.